Three runs per query, a 60/40 split and at most 5 iterations define how Anthropic's skill-creator skill (claude-plugins-official repository on GitHub) tunes a skill's description. Of the test queries, 60% are used for training and 40% are held out as a test set. Repeating each query 3 times makes the trigger rate, how often the skill is invoked, reliable. Claude is then asked for a better description in light of the failures, and each proposal is scored again on both portions. The script that automates these steps is `scripts.run_loop`.